Extra token use can appear in Claude Desktop on third-party (3P) starting with version 20.24353.0, because the conversation goes to the inference provider a further time after an answer. The repeat request is how Claude decides whether anything should be saved to its notes about the user's preferences, project context, and corrections. Those notes are the app's memory feature, and an organization that wants to avoid the added tokens can turn memory off.